`outDir.resolve(entry.id())` builds the local path for a downloaded Managed Agents session file out of its file ID. Here `outDir` is the destination folder and `entry` is an item from the session's beta file list in the Anthropic Java SDK. The ID is used in place of `entry.filename()`, because the agent or the uploader chose that name. Printing the filename beside the ID is still fine.

```java
try (var download = client.files().download(entry.id())) {
    Files.copy(download.body(), outDir.resolve(entry.id()), StandardCopyOption.REPLACE_EXISTING);
}
System.out.println(entry.id() + " " + entry.filename());
```